Add Federation Rule Workspace is an organization endpoint of the Claude API, called with `POST /v1/organizations/federation_rules/{federation_rule_id}/workspaces`. It enables a workload identity federation (WIF) rule for one workspace in the organization. The rule is identified in the URL path and the workspace in the JSON body. The call needs an OAuth access token with the `org:admin` scope, and it does not accept Admin API keys.

```
POST /v1/organizations/federation_rules/{federation_rule_id}/workspaces
```